A singer with a finished track can picture the video for it but has never operated a video model. Runway launched Runway Agent in June with people like her in mind. Today's video models are highly capable, yet the best results went to teams who knew how to use them. Runway Agent closes that gap, Anthropic's case study says, so that anyone with an idea for a commercial, a display ad or a music video can turn it into professional-quality work. The labor is divided in two. Claude reads the brief and plans the piece. Runway's skills, which capture the best practices of the company's in-house artists for a given type of output, direct the decisions Claude makes along the way.